# Decision Guide: Reading a Claude Files API Error

The Files endpoints of the Claude API offer five operations: Upload File (POST `/v1/files`), List Files (GET `/v1/files`), Download File (GET `/v1/files/{file_id}/content`), Get File Metadata (GET `/v1/files/{file_id}`) and Delete File (DELETE `/v1/files/{file_id}`). Anthropic documents three error codes for them. Start with the HTTP status, then read the `error_code` string.

**Is the status 404 with `file_expired`?**
The file has an `expires_at` value that has already passed. For that reason its content is no longer available. Of the three documented codes, this is the only one that uses 404.

**Is the status 400?**
Two codes share this status, so the `error_code` decides the next move.

- **`storage_quota_exceeded`** means the organization has used up its file storage quota. Free space by deleting files, which is done with DELETE `/v1/files/{file_id}`, and afterward retry the upload.
- **`file_not_downloadable`** means the file has `downloadable: false`. The API allows downloads only for files produced by a tool, such as the code execution tool. Check whether the file in question was generated that way.

**What is each error about?**
The scope of the problem differs among the three. A `storage_quota_exceeded` response describes the whole organization's storage, and it is the one with a documented fix of deleting and retrying. The `file_not_downloadable` and `file_expired` responses each describe a single file, the first through its `downloadable` flag and the second through its `expires_at` time.